To make an automated fixer back off a pull request, a developer comments `@claude stop`; to redirect it, the developer comments `@claude` together with an instruction. Developers also get a record of its activity, because each push is followed by a comment describing the change and the way to reverse it. These controls belong to PR Steward, a beta agent in Anthropic's Claude Ship.